Last month Elena's software company sold a subscription and she reviewed the deal as the seller. Today the company is buying consulting hours, and she wonders why a reviewer would care about that difference when both documents contain a liability clause.

The review-contract skill in Anthropic's Legal Productivity Plugin (anthropics/knowledge-work-plugins repository) gives two reasons for establishing these basics first. The contract type, whether a SaaS agreement, professional services, license, partnership, procurement or something else, affects which clauses are most material. The user's side (vendor, customer, licensor, licensee or partner) "fundamentally changes the analysis". The skill's example is that limitation of liability protections favor different parties. For Elena, the same kind of clause has to be read differently now that she sits on the customer side of a services deal, which is why the skill has Claude settle type and side at the start of the analysis.